Midnight UTC (00:00) on the first of the following month is when paused Claude API usage comes back for an organization that has spent all its usage tier permits in a calendar month. Waiting is not the only route: the organization can request a higher limit sooner, and a move to a higher tier restores access. The threshold that triggers this pause is the tier's monthly spend cap.